**We've been creating a brand-new agent in Claude Managed Agents every time we tweak the prompt, and the list is getting long. Is that how it's supposed to be done?**

For prompt tweaks, no. When it is conceptually the same agent with adjusted behavior, such as an improved system prompt or one more tool, update the existing one with `POST /v1/agents/{id}`. The change is recorded as a new version of that agent.

Create a new agent with `POST /v1/agents` when the persona or purpose is different. A quick test is the `name` field: if you would give the result the same `name`, update. A code reviewer with a sharper prompt is still your code reviewer and calls for an update, while a release-notes writer is a separate agent.